Richpanel calls itself "the AI-native helpdesk." In the company's description, AI agents resolve customer conversations end to end, and the human support team handles the exceptions. Both work in the same inbox. Richpanel says the product is built for support teams that outgrew their helpdesk. This description appears on the Richpanel AI listing in the Claude marketplace.